**Q: Must `tunnel.tokenVersion` match some version number from claude.ai? I can't work out what to put in it.**

A: Any new value will do. On a Helm install of a Claude Enterprise MCP tunnel, changing `tunnel.tokenVersion` and applying the change restarts the pods. You use it when a secrets tool writes the connect token into the Secret: the Secret stays the same, and since the tunnel client reads the token at startup, the restart is what picks up the new one.

Order matters. Have the tool write the new token, and confirm that the Secret holds it. Then change `tunnel.tokenVersion`, apply, and wait until no old pod is left and each new pod is Ready (connected to Anthropic).